# Troubleshooting Claude's PubMed Connector

The PubMed connector lets Claude search the PubMed database of biomedical literature and read papers from it. These entries cover four situations that you may run into.

**PubMed is missing from Claude Code.** Confirm first that PubMed is connected in Claude itself. Next, check that Claude Code is signed in with the same Claude account, using `/login` to switch if it is not, and restart Claude Code. Running `/mcp` should then list the connector in the claude.ai section. When it still doesn't appear, choose "Show unused connectors" at the end of that section.

**Claude returns an abstract instead of the whole paper.** The likely reason is that the paper is not in PubMed Central (PMC), the only place from which the connector can pull full text. PubMed has over 36 million citations, while PMC holds approximately 8 million full-text articles. In that case Claude can supply the title, authors and abstract if available, plus a link to the full article for you to read.

**A rate limit message appears.** The server applies rate limits to comply with NCBI guidelines. Pause briefly, then repeat the request.

**A record seems out of date.** PubMed receives new research daily, and the connector has real-time access to the latest available data from the NCBI databases. One caveat applies. Although everything comes from official NCBI sources (PubMed's MEDLINE database, PMC and the NCBI E-utilities API), it may not reflect the most current or accurate data available from the National Library of Medicine (NLM).